# Incident review: a second CA on a Docker Compose MCP tunnel

This illustrative review covers a Claude Enterprise MCP tunnel deployed with Docker Compose on two machines: a first host and an added host. The tunnel used a certificate authority (CA) that the setup component had created.

**What happened.** The added host lost its whole `data/` directory, and no current backup existed. The engineer on call recreated the directory and ran setup on that machine. The log closed with `init completed successfully`, which looked like a clean recovery.

**Why it went wrong.** Setup writes its CA and the proxy's server certificate to `data/`, and it keeps a CA that it finds there. This directory was empty, so there was nothing to keep. Setup belongs on the first host only. On an added host it can add a second CA to the tunnel and replace that host's certificate, and in this incident it did both.

**What the rebuild called for.** Without a backup, certificates go back according to the host and the certificate option:

- A CA that setup created: run setup with a new token, on the first host.
- Your own CA: copy it in, on the first host.
- Your own server certificate: copy it in, on any host.
- An added host that doesn't use your own server certificate: copy the certificate from the first host instead.

The last case applied here.

**Follow-up.** Nobody revoked the extra CA on impulse. Revoking a CA, like running setup, happens only when a documented step or fix directs it. An Owner or Primary Owner opens the tunnel's page under Organization settings > Tunnels at https://claude.ai/admin-settings/tunnels. For a research preview tunnel, these repair steps hold only on release 3.0.0 or later.